**Does a DNS server on the node stop sandboxes from starting?**

Yes, if the sandbox can reach it and internet access is blocked. Self-hosted Claude Managed Agents sandboxes won't come up while a node-level DNS server such as NodeLocal DNSCache is within reach, and this holds on any Kubernetes cluster, not on one provider alone. Operators on Azure Kubernetes Service (AKS) have extra requirements to satisfy beforehand. The setting behind both rules is `egress.mode: closed` in `cma-values.yaml`, the sandbox chart's values file.